Before announcing anything to the sales team, Owen wants proof that the Slack workspace he just linked to his company's Claude organization really went through. He clicked the final button and isn't sure where to check.

Claude Tag, the product that runs `@Claude` in Slack, shows a successful workspace pairing in two places. The first is the **Connected workspaces** list, on the **General** tab of **Claude's access > Channels > Slack** (https://claude.ai/admin-settings/claude-tag/channels/slack), where the new workspace appears with the status **Active**. The second is the **Channels** tab, where the workspace now has its own row. These appear after the pairing code is accepted, the dialog's remaining steps are completed, and **Launch Claude** is clicked on the last step.